**Pre-launch checklist: an agent that customers chat with (Python SDK)**

Run through these items before releasing a Claude Managed Agents (beta) agent whose sessions receive customer text.

☐ **`auto` is set explicitly.** This permission policy has the server evaluate each tool call before it runs, and no toolset gets it by default in the API. Set `permission_policy` to `{"type": "auto"}` in `default_config` for a whole agent or MCP toolset, or in a `configs` entry for a single tool. Custom tools take it in their definitions. On Amazon Bedrock, an agent or MCP toolset sent with no policy gets `auto`, or `always_ask` where `auto` isn't available.

☐ **Relayed text is treated as your own request.** Whatever you post in `user.message` events counts as your intent, and it can lead the server to allow a call that it would otherwise deny. Untrusted customer input forwarded there has the same standing.

☐ **Sensitive tools are on `always_ask`.** List the tools you would not let that customer run without review, and give each one `always_ask`, which makes every call wait for your approval.

☐ **Overrides are in `configs`.** An entry there replaces the toolset default for the named tool, whether the default is `auto` or `always_allow`:

```python
tools = [
    {
        "type": "agent_toolset_20260401",
        "default_config": {"permission_policy": {"type": "auto"}},
        "configs": [
            {"name": "bash", "permission_policy": {"type": "always_ask"}},
        ],
    },
]
```

☐ **MCP tool names match the server.** For an override on an `mcp_toolset`, `name` is the tool name that the MCP server reports.

☐ **The configuration reaches the agent.** Pass `tools` when you create the agent with `client.beta.agents.create`.